A regional sales manager spends her mornings working in Claude and keeps leaving it to arrange client visits in other cities. She wants to know whether the flight and the hotel can be booked in the same place where she is already working. Otto Travel is a plugin listed in the Claude marketplace for this purpose, under the description "Plan, book, and manage business travel." Its listing says it books business flights and hotels right inside Claude. To get it, she opens the listing at claude.com/marketplace/plugins/otto-travel and uses the "Add to Claude" link on that page. She can then make requests of the kind the listing suggests, such as "Ask Otto to book me SFO to JFK Tuesday morning, aisle seat, under $600".